**Reach of `sshTransport` and `sshClientPath` beyond Windows**

`sshTransport` and `sshClientPath` values that Claude Desktop receives from a bootstrap server or the Enterprise Admin Console are not confined to Windows. They also reach the macOS and Linux devices that the server or console serves. There, `builtin` switches the device to Claude Desktop's built-in SSH client, and a Windows path in `sshClientPath` makes SSH connections fail. A bootstrap server should therefore return values meant for Windows only to Windows devices.